**Q: New vault, new deployment, both as files. What order, and how do I connect them?**

Apply the vault first. With the Anthropic CLI's `ant apply` (`ant` 2.18.0 or later), most references between Claude Managed Agents files are relative paths, but `vault_ids` on a deployment takes `vlt_...` IDs. Create the vault, then copy its ID from `claude-lock.json`, where each `resources` key is the file's path as the plan prints it:

```sh
ant apply vaults/team.yaml
jq -r '.resources["./vaults/team.yaml"].id' claude-lock.json
```

Put that ID in the deployment's frontmatter and apply the deployment:

```yaml
agent: ../agents/summarizer.md
environment_id: ../environments/cloud.yaml
vault_ids: [vlt_...]
```

The vault's credentials are added separately, with `ant beta:vaults:credentials create` or an SDK.